The `data/` fixtures of the ACME Travel example in anthropics/commerce-agents are split by surface. The storefront is fed by `catalog.json`, `users.json`, `orders.json`, `policies.json` and `memory-seed.json`. The portal is fed by `merchant_metrics.json`, `merchant_campaigns.json` and `merchant_messages.json`. One file, `merchant_occupancy.json`, feeds both: it supplies the portal's calendar and the storefront's remaining-rooms count.